Updating dozens of pages is manageable when a human spots the underperforming page, chooses an action, starts the workflow and checks the result. Thousands of pieces of content spread over multiple brands and channels are a different scale, and it is the one most teams need to reach. To help marketing teams get there, AirOps moved beyond its original workflow builder. After starting with Claude's API, it adopted the Claude Agent SDK and turned its product into an agent runtime built on Claude.